The Slack plugin's listing in the claude.com marketplace suggests five prompts to try in Claude Cowork after a Slack workspace is connected:

- "Summarize the latest activity in #product"
- "Find discussions about Q3 planning"
- "Draft an announcement about the new release"
- "Generate my standup update from yesterday's activity"
- "Create a digest of #eng and #sales this week"